`BedrockBackend`, found in the Java package `com.anthropic.bedrock.backends`, points Anthropic's Java client at Amazon Bedrock (`bedrock-runtime`). Its `fromEnv()` method relies on the default AWS credential provider chain. The `global.` prefix below selects a global endpoint.

```java
import com.anthropic.bedrock.backends.BedrockBackend;
import com.anthropic.client.AnthropicClient;
import com.anthropic.client.okhttp.AnthropicOkHttpClient;
import com.anthropic.models.messages.MessageCreateParams;

void main() {
    AnthropicClient client = AnthropicOkHttpClient.builder()
        .backend(BedrockBackend.fromEnv())
        .build();

    var message = client.messages().create(
        MessageCreateParams.builder()
            .model("global.anthropic.claude-opus-4-6-v1")
            .maxTokens(256)
            .addUserMessage("Hello, world")
            .build()
    );
}
```

Models numbered 4.6 or lower lack support for API version `2026-10-21` on Bedrock and can return a 400 error, so pin an SDK version from before that default.